**Design note: a hook health dashboard for Claude Code**

The dashboard draws on `claude_code.hook_execution_complete`, the OpenTelemetry event in which Claude Code reports results for the hooks that a `claude_code.hook_execution_start` event counted.

*Grouping.* Rows are keyed on `hook_name`, which includes the matcher, as in `"PreToolUse:Write"`. Both execution events carry it along with `hook_event` and `num_hooks`, the count of matching hook commands. Two filters come from attributes present on both: `managed_only`, which reads `"true"` when nothing but managed-policy hooks is permitted, and `hook_source`, which here is either `"policySettings"` or `"merged"`.

*Outcomes.* Blocking decisions (`num_blocking`) are plotted apart from failures that did not block (`num_non_blocking_error`). `num_success` and `num_cancelled`, the hooks cancelled before finishing, complete the panel. Latency comes from `total_duration_ms`, which is the wall-clock duration of all matching hooks rather than of a single one.

*Output size.* This panel depends on Claude Code v2.1.280 or later. It charts `stdout_chars`, which covers only matching hooks that succeeded, beside `additional_context_chars`, `system_message_chars`, and `initial_user_message_chars`, the character totals for returned `additionalContext`, `systemMessage`, and `initialUserMessage`. A rise in `num_outputs_persisted` shows more hook outputs passing the 10,000-character cap and being saved to a file by Claude Code.

*Left out.* No panel relies on `hook_definitions`. That JSON serialization of the hook configuration is included on the start and complete events only if two things are on together: detailed beta tracing and `OTEL_LOG_TOOL_DETAILS=1`.